**Why `helm template` shows `v1alpha1` on `gke`**

Rendering the `cma-sandboxes` Helm chart from anthropics/anthropic-cli for the `gke` platform yields `v1alpha1` for the SandboxTemplate and SandboxWarmPool by default. The chart uses `v1beta1` where the cluster serves it and falls back to `v1alpha1` elsewhere. To get `v1beta1` in rendered output, declare that API version:

```sh
helm template cma oci://us-docker.pkg.dev/anthropic-public-registry/sandboxes/charts/cma-sandboxes --version <version> --namespace cma -f my-values.yaml --api-versions extensions.agents.x-k8s.io/v1beta1
```

To name a version outright instead, set `gke.sandboxAPIVersion`.